Whether a Claude Console organization has a parent organization decides where it stands with the Compliance API. One that is linked to a parent belongs to a Claude Enterprise tenant. One without a parent is not part of any such tenant, and it authenticates its Compliance API requests with Admin API keys. The term for this second case is a standalone Claude Console organization.